**Q: What does the Brightcove MCP server actually do?**

A: It connects Claude to your Brightcove account so that you can work with your video content in plain language. MCP stands for Model Context Protocol, and the server is the piece that gives Claude tools for acting on the Brightcove platform. In practice, you describe what you want in ordinary sentences, such as asking Claude to search for a video or update a playlist, and Claude uses the server's tools on your account. The Brightcove listing in the Claude marketplace says that every action runs under your own account's permissions, and that your Brightcove account must have the MCP server enabled.